**Full checklist of Sonnet 5.5 → 5.6 breakages, please.**

Nine changes in Claude Sonnet 5.6 can break Claude API code written for Claude Sonnet 5.5:

1. Thinking can't be disabled.
2. Responses can start with thinking blocks.
3. Editing earlier turns returns an error by default.
4. Structured outputs have a new stop reason for rare schema mismatches.
5. Most nonstandard schema keywords return an error.
6. Computer use requires the toolset.
7. The advisor tool (beta) accepts fewer advisors.
8. Some MCP server names return an error.
9. Extended batch output isn't available.

Work through them with the Claude Sonnet 5.6 migration guide. If you call the model through a cloud platform, check that platform's model ID and setup before anything else.